Leaving the host out of a database connection string is acceptable in self-hosted Claude Managed Agents only when something else supplies it. With no host named anywhere, the upgraded server doesn't start, no matter which release you are coming from. To fix such a string, write the host into it, add the host to the PostgreSQL service file that the string uses, or set the `PGHOST` variable.